**A quickstart-based server may not be ready for files**

A developer who built an MCP server by following the Claude connector quickstart, and who now wants tools to receive files from Claude or return files to it, should check the installed library version first. File transfers run on an experimental MCP extension and require support for MCP revision 2026-07-28. One version is known to handle neither direction, uploads or downloads: 1.32.2 of the quickstart's package, `@modelcontextprotocol/sdk`.